**"Start fresh" and paid plans bought directly from Anthropic**

"Start fresh" closes a personal Claude account without moving its work into a Team or Enterprise organization, and it also handles the subscription when that subscription came directly from Anthropic. A Pro, Max, or Ultra plan bought directly, not through a mobile app, is canceled for you, and you get a prorated refund. Plans bought through app stores follow other rules: Anthropic only asks Google Play to cancel, and "Start fresh" isn't offered until an Apple App Store plan has ended. The account closure itself can't be undone.